**Host, folder and credential checks for `/resume` over SSH**

Listing saved sessions with `/resume` in a Claude Desktop SSH remote session can be blocked from three directions: a credential kind that doesn't work on a remote host, a folder that `allowedWorkspaceFolders` (the workspace folder restriction) doesn't permit, or a host that `sshHostAllowlist` (the SSH host allowlist) doesn't cover. Review all three when a user reports that the list fails to load with `Your organization's settings don't allow resuming sessions from this host or folder.`